**The context window in Claude Code**

The context window determines how much material Claude can store and reference while working in Claude Code. That material includes the conversation with the user, the contents of files, the outputs of commands, and more. The window has a limit, and on reaching it Claude Code compacts the conversation by removing or summarizing content to return to a usable size.